"Piloting Claude in Chrome" is the Anthropic post, dated August 25, 2025, that announced a limited test of a Claude extension for the Chrome browser. In it, Anthropic said that internal testing can't replicate the full complexity of how people browse in the real world. It named three things that testing in-house cannot fully reproduce: the specific requests people make, the websites they visit, and how malicious content appears in practice. The post also said that malicious actors are constantly developing new forms of prompt injection attacks, in which instructions hidden in websites, emails, or documents trick an AI into harmful actions.